Anthropic's effort comparison example, which sends one prompt at every Claude API effort level, lists these supported models: claude-fable-5-2, claude-mythos-5-2, claude-fable-5-1, claude-mythos-5-1, claude-fable-5, claude-mythos-5, claude-mythos-preview, claude-opus-5-6, claude-opus-5-5, claude-opus-5, claude-sonnet-5-6, claude-sonnet-5-5, claude-sonnet-5, claude-haiku-5-5, claude-opus-4-8, claude-opus-4-7, claude-opus-4-6, claude-sonnet-4-6 and claude-opus-4-5-20251101. Effort controls the tokens spent on a response, and the levels available differ by model.